`worker`, under `client.beta.environments.work` in Managed Agents (beta), is a factory. Calling it returns an `EnvironmentWorker`, the worker class for self-hosted environments and the very class that Python code can import from `anthropic.lib.environments` or TypeScript code from `@anthropic-ai/sdk/helpers/beta/environments`. Three client methods share its namespace: `poller`, `stats` and `stop`.

```
client.beta.environments.work.worker(...)   # returns EnvironmentWorker
client.beta.environments.work.poller
client.beta.environments.work.stats
client.beta.environments.work.stop
```